A cryptographer suspects that, among many parallel attempts, a few will refuse, come back blank or drift to another question, and he does not want those contaminating the plan. The math-proof plugin's siege skill handles this with a screening step. From round 2 on, the plan brief has the judge, the sub-agent that plans each round, screen first as it reads the previous round's result files.

The test is whether each file is a genuine attempt at its query. A refusal fails, as does an empty or near-empty file, off-topic text or work on a different problem. Such files are marked DEGENERATE and ignored in the remaining steps of the plan. The bar is about effort on the right question, not correctness: "This is screening, not grading: a wrong, weak or incomplete answer is still OK."